Four routes let a tool execute even though Claude's output failed to match its schema. One is eager execution through `run_tools_eagerly` (Python) or `runToolsEagerly` (TypeScript). Another is placing the failed turn last via `pushMessages()` or `setMessagesParams()` in TypeScript or PHP. A third is calling Python's `generate_tool_call_response()` or TypeScript's `generateToolResponse()`. The last is an SDK released before August 26, 2026, which may execute even an unfinished call and should be updated to the latest version. Outside these, the beta Claude SDK tool runner runs nothing from a turn that stops with `schema_enforcement_failed`, a stop reason on models later than Claude 5.5.